**Q: I passed `--permission-mode auto`, but Claude Code is prompting me like it's in Manual. What happened?**

Most likely auto mode wasn't available to that session. When `auto` is selected but can't be used, Claude Code starts the session in Manual mode instead. The fallback applies however `auto` was chosen, whether by the flag, a settings file, or the built-in default.

Auto mode, where a classifier model reviews actions for you, is unavailable in two kinds of situation. One is that the session misses the availability requirements, for instance because a settings file turns auto mode off or the model in use doesn't support it. The other is that Anthropic has temporarily turned it off server-side. Check your settings files and your selected model first.